**How to print a working Console trace link for a Managed Agents session**

In Claude Managed Agents, a session is a running agent instance inside an environment. Each session gets a live trace view in the Anthropic Console, where tool calls and messages appear in real time. The address follows this pattern:

`https://platform.claude.com/workspaces/{workspace}/agents/sessions/{session_id}`

Print it immediately after the session is created, so the person running your code can follow the agent's work.

1. **Find the workspace that owns your API key.** The `{workspace}` segment has to match it. Use the literal `default` only if the key belongs to the organization's Default workspace.
2. **For any other workspace, get its ID.** You can read it in the Console URL bar. The session response carries no workspace field, so your code cannot derive the value from the object it just created.
3. **Keep the ID in configuration next to the API key.** The Console offers no session route that works without a workspace, so the link cannot be built without this value.
4. **Log the URL.** In TypeScript, using the SDK's beta namespace:

```ts
// workspace: config value stored alongside the API key
const session = await client.beta.sessions.create({
  agent: agent.id,
  environment_id: environmentId,
  title: "Hello World Session",
});

console.log(
  `https://platform.claude.com/workspaces/${workspace}/agents/sessions/${session.id}`,
);
```

Here `agent` is an agent created earlier with `client.beta.agents.create()`, and `environmentId` identifies an existing environment.

If you hardcode `default` while the session lives in a different workspace, the link opens a "Session not found" page. The Console does not redirect automatically. Clicking **Search workspaces** on that page locates the session.